**Our agent talks to one API, uses an MCP server and installs dependencies. What networking setup is recommended in Claude Managed Agents?**

Use `limited` networking and spell out an `allowed_hosts` list. The principle is least privilege: give the sandbox only the minimum network access that the agent requires, and audit the host list regularly. For your three needs, a cloud environment in the Python SDK (Managed Agents is in beta) looks like this:

```python
environment = client.beta.environments.create(
    name="api-access",
    config={
        "type": "cloud",
        "networking": {
            "type": "limited",
            "allowed_hosts": ["api.example.com"],
            "allow_mcp_servers": True,
            "allow_package_managers": True,
        },
    },
)
```

The host entry covers the API, `allow_mcp_servers` covers MCP endpoints configured on the agent, and `allow_package_managers` opens public registries and code hosts.